Lena maintains a mobile game's build scripts, which live at `/opt/project` inside her agent's sandbox. She has been opening each task with "first change into the project folder" because the agent's tools start somewhere else.

Claude Managed Agents on Amazon Bedrock has a setting for this. The optional `working_directory` body parameter of the beta Create Session endpoint (`POST /anthropic/v1/sessions`) is the absolute path in the sandbox where the session's built-in tools start:

```json
{ "working_directory": "/opt/project" }
```

The value takes up to 1024 printable ASCII characters and cannot contain a ".." segment. Left out, it defaults to `/mnt/workspace`, and null or an empty string selects that same default. In a session that has an `s3_mount` or `s3_object` resource, a `working_directory` that cannot be created is reported through `session.error` events.